A network engineer at a regional bank's software team gets a ticket: which addresses must be open so that developers can log in to Microsoft Foundry from their terminals with their Microsoft accounts?

The ticket concerns in-app Entra ID sign-in in Claude Code (version 2.1.345 or later), shown on the Enterprise Admin Console's **Connection** page as **Foundry** with **Interactive sign-in**. Both the developer's terminal and the developer's browser must reach `login.microsoftonline.com`. The engineer should also check the **Entra ID sign-in flow** field. If it is `device-code` or empty, the browser must reach `microsoft.com` as well.

Network access is only half of the requirement. Each developer signs in with a Microsoft Entra ID account, and that account needs access to the organization's Microsoft Foundry resource. Signing in to the organization tells Claude Code where to send requests, but it doesn't grant that access.